Connecting an AI pipeline to a Zoom meeting's RTMS (real-time media) stream takes three values in the Zoom plugin's AI Integration example from anthropics/knowledge-work-plugins: a server URL, a stream ID and a signature.

```javascript
const { server_urls, stream_id, signature } = req.body.payload;

aiPipeline.connect({
  url: server_urls[0],
  streamId: stream_id,
  signature: signature
});
```

All three come from the webhook's `req.body.payload`, and the URL used is the first entry, `server_urls[0]`. The handler ends with `res.status(200).send();`, returning HTTP 200. The connection code runs only when `req.body.event` equals `meeting.rtms_started`.